**Port 8443 inside, no port outside**

An authorization server at `https://sso.example.corp:8443` is addressed by Claude without the port, for example as `https://auth.abc123.tunnel.anthropic.com`. All paths on the internal host and port come along, open to Claude and to any process able to reach the tunnel's proxy, which is why an OAuth-only address is the better target if you have one. The mapping comes from an MCP tunnel route in Claude Enterprise: here its name is `auth`, the remainder of the hostname is the tunnel domain from the tunnel's page in claude.ai, and it works without a connector.